Seven kinds of portfolio information are never to be inferred from an account's current value or from a report: holdings, performance, allocation, drift, gains, fees and flows. A current value is none of these things. The prohibition covers work with portfolio systems whose tools give a value and run reports yet return no structured holdings, and Anthropic records it in `partials/rules/report-only-systems.md`, a rules file of the Claude for Financial Advisors plugin.